A vendor of warehouse management software deploys its Claude assistant on whichever cloud each customer already uses. The assistant has hundreds of functions, and the developer wants them loaded only when needed, in a way that works across those deployments. The current AWS integration uses Bedrock's Converse API.

The tool search tool, which lets Claude search a tool catalog and load definitions on demand, is stable on the Claude API, Amazon Bedrock, Claude Platform on AWS, Claude Models on Google Cloud (both Anthropic managed and Google managed) and Microsoft Foundry. One restriction affects this vendor: on Amazon Bedrock's bedrock-runtime, tool search is available through the InvokeModel API and not through the Converse API.

The bedrock-runtime calls therefore need to move to InvokeModel. The request then includes `tool_search_tool_regex_20251119` or `tool_search_tool_bm25_20251119` in `tools`, with a Claude 4.5 or later model.